**A teammate already has the self-hosted Claude Managed Agents download, yet I see nothing when I log in. Who grants this?**

Requests go through your Anthropic account team, which handles access both to self-hosted Claude Managed Agents and to the download of its release archive. The archive is a prerequisite for starting the Docker Compose stack, so sort this out first.

You may not need a new request, though. If your teammate's access comes from a Claude Console organization that you also belong to, sign in to the Claude Console at https://platform.claude.com, switch to that organization, and reload the self-hosted quickstart page. If none of your organizations has access, contact the account team.